**Making centrally distributed plugins count as the company's own**

Farah manages Claude Code for a logistics company. Her team publishes internal plugins in a remote marketplace, and she wants Claude Code to treat them as the organization's plugins. Her managed settings still carry a `pluginDigests` entry from an earlier rollout.

Claude Code 2.1.325 (November 13, 2026) changed which plugins qualify. Plugins of a remote marketplace count as the organization's when managed settings declare them, enable them and list them in `prependPlugins` or `appendPlugins`. Farah checks that her managed settings do all three for each internal plugin.

The same release deprecated `pluginDigests`, and Claude Code ignores it. Her old entry has no effect on 2.1.325, so she should not rely on it and should put her effort into the `prependPlugins` or `appendPlugins` list.